**When and by whom: tracking changes to a federation rule**

Creation, update and archival each get a time and an actor ID on a Claude API federation rule. For creation the pair is `created_at` and `created_by_actor_id`, for updates it is `updated_at` and `updated_by_actor_id`, and for archival it is `archived_at` and `archived_by_actor_id`. All six appear in the example response of List Federation Rules, the beta endpoint at `GET /v1/organizations/federation_rules`. Archived rules are listed only when the request sets `include_archived=true`.